**Parsing a Managed Agents JWT that contains an unfamiliar field**

Your authorization server decodes a JWT from Anthropic and finds a claim that its code has no handling for. The right behavior is to disregard that claim and base the decision on the required checks, such as issuer, signature, audience and expiry. This rule holds for workload authorization grants, the JWTs through which Claude Managed Agents agents obtain MCP server access tokens with their own identity. Access to this beta is by request.